The `fable` alias in Claude Code selects the Fable model for your hardest and longest-running tasks, and its target has changed over time. In versions before v2.1.154 it resolved to Fable 5 on every provider. It changed to Fable 5.1 in v2.1.257 and to Fable 5.2 in v2.1.321. Neither of those two changes applied to Claude apps gateway sessions.